Less than a day is how long it took one AI Excel company to implement its integration with Claude, as Anthropic's customer case study reports. That company is Crunched, which was founded by Philip Borge and Michael Sakowski to speed up Excel modeling for finance and consulting professionals, and which selected Claude after evaluating multiple large language models.